The SDK versions JSON file from Anthropic gives the latest version of the `ant` CLI and of each Claude API client SDK in machine-readable form. Its address is:

```
https://platform.claude.com/docs/sdk-versions.json
```

The versions cover the command-line tool and the client SDKs for Python, TypeScript, C#, Go, Java, PHP, Ruby, and Rust (in beta). Fetch the file whenever a program needs those numbers as JSON.